Connecting to an approved server tells Devon very little. He is a security engineer who limited Claude Desktop to a handful of development hosts, and those hosts were reachable before his change too. What he needs to see is a refusal.

The `sshHostAllowlist` key in Claude Code's managed settings lists the hostname patterns that Claude Desktop may open SSH sessions to. To test a non-empty list, Devon restarts Desktop on a computer that received the key, where the user signs in with a Claude account. He adds an SSH connection with a hostname that isn't on the list, such as `other.example.com`, and selects **Test connection**. An applied allowlist produces this message:

```text
Connection failed: Blocked by policy
```

The list governs which hosts Desktop connects to and doesn't control network egress.